**`DISABLE_COMPACT` and recognized model IDs in Claude Code**

`DISABLE_COMPACT` disables all compaction in Claude Code. It is also the condition for `CLAUDE_CODE_MAX_CONTEXT_TOKENS`, which declares the context window to assume, to take effect on an ID that resolves to a model Claude Code recognizes. An ID resolves this way when it contains a Claude model name that Claude Code knows, such as `anthropic/claude-opus-4-8`, `us.anthropic.claude-…-v1:0`, or the dated `claude-sonnet-4-5@20250929`. IDs with `[1m]` are included: `claude-opus-4-8[1m]` resolves to Opus 4.8 even when `CLAUDE_CODE_DISABLE_1M_CONTEXT` is set.